Priya maintains an internal tool for a design agency, and she wants it to tidy up old brainstorming boards in Zoom by correcting their basic details and removing the ones nobody needs. She has to know which permission her app should request.

The partner-built Zoom plugin for Claude, in the anthropics/knowledge-work-plugins repository, includes a reference of Zoom's classic OAuth scopes, the named permissions an app requests. It associates `whiteboard:write:admin` with exactly two APIs: Update whiteboard basic information and Delete a whiteboard. The scope's description reads "Update or trash my whiteboard".

That one scope matches both of Priya's jobs. The similarly named `whiteboard:write` would not, because its list pairs Delete a whiteboard with Create a new whiteboard and leaves out the update API.